**Checklist for the day you link a customer (Claude Platform OAuth, Linked billing, beta)**

Linked billing lets your app bill a customer's Claude organization, and each linked customer has an OAuth access token that bills only them. It is part of Claude Platform OAuth, a Beta Service that can change and might not suit production use. Work through these items when you plan to use per-customer tokens.

1. **Turn on Offline access for the app.** A refresh token, which you trade for new access tokens, requires this setting.
2. **Get the right approval.** The customer must approve `billing:attribution offline_access`. Someone who approved without `offline_access` can simply approve again. The new approval replaces their connection, and no unlink is required.
3. **Keep what the code exchange returns.** It gives you the customer's OAuth tokens and a connection ID. The connection is the record that joins the customer's Claude organization to one of your user profiles.
4. **Lock the tokens away.** Put the access token, the refresh token and both expiry times in a secret store readable only by the service that refreshes them. Whoever obtains an access token can run up that customer's bill until it expires. After a leak, unlink the customer first and then link them again. After losing a refresh token, link them again.
5. **Schedule two deadlines.** The access token is good for at most 1 hour, so exchange the refresh token for a new pair before then. The refresh token is good for at most 1 year counted from the code exchange. Refreshing doesn't move that date, so link the customer again before it arrives.
6. **Confirm the default workspace.** Requests with the token run in the workspace set as your app's default. Archiving that workspace revokes every token in it.